# Troubleshooting guide: what changed, and where did it run?

These questions concern the on-call dashboard built in Anthropic's Ship Your First Managed Agent workshop, where a lead agent (the commander) and its investigator agents run on Claude Managed Agents.

**The commander's behaviour was edited. What is needed to see it?** Start a new session and ask again. In the optional step of Part 1, Claude Code is told to "make the commander end every answer with a one-line status for an exec". That edit publishes version 2 of the agent. An unchanged agent ID is normal, because the ID stays the same across the edit.

**Memory was added, but the open session does not use it. Why?** Memory attaches when a session is created, so a new session is required. Part 3 mounts two memory stores: a read-only team history seeded from `memory-seed/`, and a read-write notebook belonging to the agent.

**The notebook has nothing in it. Is that a fault?** No. The notebook starts empty, and the agent writes notes to it when the incident is run.

**Where did a given tool call execute?** Check its label. Calls marked `sandbox` ran in the agent's cloud container, and calls marked `local` ran on the laptop in `handle_tool()`.

**Does each investigator have a container of its own?** No. In the Part 2 multiagent setup, all threads share one container. What each investigator thread keeps to itself is its context and its model setting.

**Where do investigators' custom tool calls show up?** They arrive on the same event stream that carries the commander's calls.